**Explicit credentials or no arguments: two Python constructors for federated Claude API access**

Under Workload Identity Federation, every token exchange sends a JWT from your identity provider along with a set of IDs: the federation rule (`fdrl_...`), the service account (`svac_...`), your organization, and your workspace when the rule covers more than one. The Anthropic Python SDK can receive these values in two ways.

**In code.** Each value is a constructor argument, and `IdentityTokenFile` points at the file holding the JWT.

```python
from anthropic import Anthropic, WorkloadIdentityCredentials, IdentityTokenFile

client = Anthropic(
    credentials=WorkloadIdentityCredentials(
        identity_token_provider=IdentityTokenFile(
            "/var/run/secrets/anthropic.com/token"
        ),
        federation_rule_id="fdrl_...",
        organization_id="00000000-0000-0000-0000-000000000000",
        service_account_id="svac_...",
        workspace_id="wrkspc_...",
    ),
)
```

**From the environment.** With no arguments, the SDK resolves credentials from environment variables or the active profile.

```python
from anthropic import Anthropic

client = Anthropic()
```

| Explicit form | Environment variable |
|---|---|
| `federation_rule_id` | `ANTHROPIC_FEDERATION_RULE_ID` |
| `organization_id` | `ANTHROPIC_ORGANIZATION_ID` |
| `service_account_id` | `ANTHROPIC_SERVICE_ACCOUNT_ID` |
| `workspace_id` | `ANTHROPIC_WORKSPACE_ID` |
| `IdentityTokenFile` path | `ANTHROPIC_IDENTITY_TOKEN_FILE` |

The zero-argument form is the recommended pattern for production. One container image ships everywhere, and each environment injects its own five variables. A leftover `ANTHROPIC_API_KEY` ranks above the federation variables and silently overrides them, so confirm that it is unset.

Neither form takes an API key, and `client.messages.create(...)` is called the same way after either one. The SDK sends the federated access token on each request and repeats the exchange before that token expires.